**Q: I've got `AWS_REGION` and `AWS_PROFILE` exported, so `ant` should automatically route to Claude Platform on AWS, right? It doesn't seem to.**

It won't, and that is by design. Most AWS machines set `AWS_REGION` and `AWS_PROFILE` for other reasons, so the `ant` CLI doesn't treat them, on their own, as a request to use Claude Platform on AWS. It selects AWS when you supply one of these:

- the `--aws-region` flag
- the `--aws-workspace-id` flag
- the `ANTHROPIC_AWS_WORKSPACE_ID` environment variable
- an AWS API key

With your current setup, adding the workspace variable selects AWS:

```sh
export ANTHROPIC_AWS_WORKSPACE_ID=wrkspc_...
ant models list
```

If requests still go elsewhere, run `ant auth status`. `ANTHROPIC_API_KEY`, an auth token, a `--profile` profile or Google Cloud settings take precedence over AWS.